**I followed MCP auth work back in June 2026 and things look different now. What changed, and when?**

The Model Context Protocol (MCP) Authorization Interest Group received its initial charter on 2026-06-02, and the charter changed twice after that.

On 2026-08-17 the group was re-chartered as the single venue and channel for authorization work. Its calls became agenda-driven, feedback on SEPs came into scope, and the `#auth-wg-*` Discord channels and the Enterprise-Managed Authorization Interest Group were folded in. That is why the discussion you remember from separate channels now sits in `#auth-ig` threads.

On 2026-11-10 the charter's statements about SEP sponsorship were changed to defer to the SEP guidelines.